**I assumed the GoCardless MCP in the Claude marketplace was just an endpoint reference, nothing on webhooks or sample code. Right?**

That assumption is too narrow. GoCardless MCP is the name that the Claude marketplace listing for the GoCardless plugin uses when describing what the plugin knows, and API endpoints are only one of four areas it names. According to the listing, the GoCardless MCP provides "comprehensive knowledge" of API endpoints, integration patterns, webhooks, and code samples. The listing describes this coverage as extending "across all supported languages." Webhooks and sample code are therefore both explicitly included, alongside the endpoints and the patterns for building a GoCardless integration.